**`/fork` and `/subtask`**

`/fork` is a Claude Code slash command that was redefined in version 2.1.212. It now copies the current conversation into a new background session while the user keeps working, and the copy gets its own row in `claude agents`. Earlier, `/fork` launched an in-session subagent; that behavior moved to `/subtask`. When the session has no title, 2.1.212 names the copy after the user's prompt so its row is recognizable in the agent view.